An alert fires, a responder names a root cause, a fix goes in, and the incident is resolved once metrics return to baseline. That sequence makes up a short made-up incident thread that serves as test material in the On-Call Kit, Anthropic's anthropics/oncall-kit repository on GitHub. Nothing in the thread describes a real event: the responder, the 2026-05-11 date, the `artifact-store-errors` alert and the faulty cleanup job are all fictional, and the title carries the explicit label "FICTIONAL — test fixture". The thread is numbered INC-2043 and is stored at `test-fixtures/corpus/threads/INC-2043.md`.